Seeing the organization's default workspace on an activity about a Dream (an asynchronous memory-consolidation job) is expected in the Claude Compliance API feed when the credentials were organization-scoped. The value sits in the optional `workspace_id` field, which names the workspace that owns the dream. The job itself has a tagged ID beginning with "drm_", stored in `dream_id`. Both fields belong to `platform_dream_created`, `platform_dream_cancelled` and `platform_dream_archived`, as in this excerpt:

```json
{
  "type": "platform_dream_archived",
  "dream_id": "drm_01HX...",
  "workspace_id": "wrkspc_01HX..."
}
```